It looks tidy to a wine-pairing app's developer to put standing reminders, such as "suggest bottles from the house list only", immediately below the conversation summary and above the recent exchanges.

That slot is off limits. With on-demand compaction on the Claude API (beta `compact-2026-09-04`), the `compaction` block replaces the summarized messages, and the kept turns (those appended after the compaction request) follow it. A `role: "system"` message inserted between the block and the kept turns breaks the kept turns' thinking.

The reminder does need restating if it originally sat among the summarized messages, since it stops applying once the block is adopted. The working order on the first request that uses the block is: the block, the kept turns, the new `user` turn, and then the `role: "system"` message. The app leaves that message there afterward.